**`read:claude_tag` plus `write:claude_tag` on one key**

`read:claude_tag` opens every `GET` endpoint of the Claude Tag API (beta, Claude Enterprise organizations only), and `write:claude_tag` opens every `POST` and `DELETE` endpoint. The two don't overlap: write access carries no read access, so an Enterprise Admin API key that does both jobs must hold both scopes. No third scope substitutes for either one. A key limited to `write:claude_tag` does still see the changed resource, because the response to a change includes it.